A Remote Control session named `myhost-graceful-unicorn` shows the naming pattern that Claude Code adopted on April 4, 2026, in version 2.1.92: the name begins with the hostname of the machine by default. Anyone who prefers a different start to the name can replace the hostname prefix with the `--remote-control-session-name-prefix` flag.